Months ago, a data analyst named Grace saved an MCP server in the MCP Inspector under a throwaway label. Her scripts and colleagues now need a clearer name, and she would prefer not to remove the entry and rebuild it.

The MCP Inspector CLI renames a catalog entry (a saved, named server) through `servers/edit` with `--rename`. The current name goes in `--server`, the new one in `--rename`:

```bash
mcp-inspector --cli --method servers/edit --server my-server --rename my-renamed-server
```

The command writes the catalog without connecting to the server, and a running web client picks up the new name. Two conditions block it. If the Inspector uses an in-memory secret store, `--rename` is refused, since secrets would be lost when the run exits. If she points at a `--config` file instead of the writable catalog, the write is refused as well.